**Q: I'm new to co-browsing and trying to work out my options for hiding what customers type. How many approaches does the Zoom plugin's form assistance guide give, and does it favor one?**

It gives three. The Form Completion Assistant use case, part of the partner-built Zoom plugin in Anthropic's knowledge-work-plugins repository, lists these privacy protection patterns for form assistance with the Zoom Cobrowse SDK:

1. Full masking hides sensitive fields completely from the support agent, and it is the pattern marked as recommended.
2. Partial masking reveals part of a value, such as the last 4 digits. It is not natively supported and requires custom implementation.
3. Contextual masking changes the masked fields by form step. Updating the settings dynamically requires re-initialization in the current SDK version.